Keeping each agent session isolated from the others, while stopping the agent from contacting anything except the Anthropic API, is the goal of one deployment option in Anthropic's Claude Agent SDK hosting cookbook. It meets that goal with a Kubernetes cluster, where one pod is dedicated to each session and the restriction on outbound access is enforced at the network level. That option is Tier 3, found in the `claude_agent_sdk/hosting/kubernetes` directory of anthropics/claude-cookbooks.